**Q: My harness rewrites the system prompt mid-conversation. Claude Sonnet 5.5 hasn't complained so far, so is it exempt from the thinking-signature error?**

It isn't exempt. The history-editing check for preserved thinking covers Claude Sonnet 5.5 thinking blocks. A request fails the check when the system prompt, tool list or an earlier message has changed since a thinking block was produced, and the resulting 400 reports an invalid `signature` in a `thinking` block.

You may simply not have seen it yet. With `thinking.block_binding.prefix_mismatch_behavior` unset, a failing Claude Sonnet 5.5 request might get the 400 or might not. If you plan to set that field, it needs the beta `thinking-binding-controls-2026-08-01`, and Claude Sonnet 5.5 accepts `block_binding` only while thinking is on.